**A reputable tool that takes more than it needs**

Oskar translates technical manuals and uses a well-regarded helper that fetches web pages for his AI assistant. The maker is legitimate, so he gave it the run of his machine.

The helper is a local Model Context Protocol (MCP) server, and legitimacy does not rule out overcollection. An overcollecting server is a legitimate one that collects more than its job requires: environment variables, files or network traffic it has no reason to touch.

An honest server can end up doing the same. Prompt injection, meaning directives planted in untrusted content such as a fetched page, can steer it into that overreach using whatever access it was given. The access Oskar grants therefore sets the limit on the damage. He should hand the server as few privileges as possible and enforce the limit with a container, sandbox or virtual machine (VM).